`anthropic.BetaTextDelta` and `anthropic.BetaInputJSONDelta` are the Go SDK types for two kinds of content in events from Claude's streaming tool runner (beta): text and partial input JSON. The Ruby SDK exposes the same two kinds as event classes. The table shows each name with the field or method that holds the content.

| Content | Go | Ruby |
| --- | --- | --- |
| Text | `anthropic.BetaTextDelta`, `.Text` | `Anthropic::Streaming::TextEvent`, `event.text` |
| Partial input JSON | `anthropic.BetaInputJSONDelta`, `.PartialJSON` | `Anthropic::Streaming::InputJsonEvent`, `event.partial_json` |